The setup token is one of two kinds of token for an MCP tunnel in Claude Enterprise; the other is the connect token, which authenticates the tunnel client's outbound connection. Revoke the setup token after setup is finished. This step applies to a tunnel installed on Helm and to one installed on Docker Compose. An attacker who holds a setup token together with a connect token can add their own certificate authority and impersonate the organization's proxy.